A frontend developer wants the agent's answer to appear as it is written rather than all at once.

The Chat SDK × Claude Managed Agents quickstart in anthropics/claude-quickstarts does this with one query param, set when `src/managed-agents.ts` opens the event stream. It is always on there:

```ts
event_deltas: ["agent.message"]
```

With it, each agent message arrives in three stages instead of one. `event_start` gives the id that the buffered (complete) `agent.message` will carry. A run of `event_delta` text fragments follows while the model writes. The buffered `agent.message` comes last.

The bridge between Managed Agents and the Chat SDK opens a streamed `thread.post(asyncIterable)` on `event_start`, so the bubble appears immediately. It pushes each fragment straight through, and it closes the post when the buffered event arrives.